Samuel, a technical lead at a property rental platform, is drawing up an inventory of what an assistant could touch in his company's Didit account. He has already noted the case, compliance and list tools and wants to know what else there is. The Didit plugin in the Claude marketplace lists seven more tools for the Didit MCP server, which gives Claude access to Didit's identity and fraud tools:

```
didit_alert_configure
didit_alert_list
didit_branding_get
didit_branding_update
didit_analytics
didit_audit_log_list
didit_context_get
```

The first two, `didit_alert_configure` and `didit_alert_list`, are for alerts. The next pair, `didit_branding_get` and `didit_branding_update`, are for branding. Three stand alone in Samuel's inventory: `didit_analytics`, `didit_audit_log_list` and `didit_context_get`.